Two bugs share a ticket at a genealogy website whose research helper runs on Claude. One alert pages someone when an expected security record has not shown up by noon. Another reports inflated totals because a retried import saved some records twice.

Guidance for Security posture detection rules on Claude Platform addresses both. A rule should fire on an activity that the SIEM (security information and event management system) has stored, never on the absence of one. An activity missing from storage may simply be late, or the change may be one that the Compliance API Activity Feed does not record. The noon alarm should go; comparing stored activities with current Security posture results is a separate check.

For the totals, deduplicate activities by `id` before any rule counts them. Anthropic's sample burst rule counts distinct identifiers in its last line:

```sql
| where count(distinct id) >= 10
```